A professor was deciding whether to have her law students take part in an open-source legal tooling project, and she asked what actually happens to someone who behaves badly there, including the people in charge. The enforcement terms in the Code of Conduct of Anthropic's GitHub repository anthropics/claude-for-legal give her the answer. Participants who violate the code may be warned, temporarily banned, or permanently removed from project participation. The project maintainers determine which of these applies. Maintainers are subject to the code too: those who do not follow it, or who do not enforce it, may face the same consequences. A maintainer who ignores a violation can therefore be warned, banned for a time or removed, as can the participant who committed it.